The graphing skill in Anthropic's claude-tag-data-viz plugin tells Claude to infer chart colors from context. Claude is to check the conversation and its memory for design indicators, such as a tailwind config, CSS variables, or brand guidelines, and to consider what the data means: red or amber for errors, green for success. The findings go to two functions of chartkit, the skill's helper kit:

```python
theme(bg=...)       # destination background
palette(base=...)   # brand colors
```

Brand colors may also be used directly. The defaults apply only when nothing is inferable.